# Planning worksheet: a group roster built on the Compliance API

The goal is a report that lists each group in a Claude Enterprise organization together with its members. Working backward from the data gives the credential.

**Which endpoint families does the report touch?** Two: groups and group members.

**Which scopes do they require?** Scopes are permissions on a key, and these two families need different ones.

| Report column | Endpoint family | Scope |
| --- | --- | --- |
| Group | Groups | `read:compliance_org_data` |
| Member | Group members | `read:compliance_user_data` |

`read:compliance_org_data` also opens organizations, roles and effective organization settings. `read:compliance_user_data` also opens chats, files, projects, project attachments, sessions and users.

**Which key can hold them?** The Compliance API accepts a Compliance Access Key (`sk-ant-api01-...`) or an Admin API key (`sk-ant-admin01-...`). On Claude Models on Google Cloud (Anthropic managed) and Claude Platform on AWS, platform credentials take the place of a key. For this report the Compliance Access Key is the choice. It is the full-access option, reaching the Activity Feed, chats, files, projects, sessions, users, organization metadata and organization settings.

**What happens with the other key?** A Console Admin API key calling a directory or content endpoint gets a 403 that names the scope the endpoint family requires. It cannot carry either scope in the table. Only a Compliance Access Key created in claude.ai can.

**Is any organization type ruled out?** Yes. A standalone Claude Console organization, which has no parent organization, can't create a Compliance Access Key.